**Briefing: what Mark Pike had built with Claude, and what he foresaw**

**Subject.** Mark Pike, Associate General Counsel and product lawyer at Anthropic, as profiled in Anthropic's December 8, 2025 article on how its legal team uses Claude.

**Term.** A skill is a file of instructions, scripts and resources that Claude loads when it is relevant to a task, packaging expertise into a reusable workflow.

**Already working.** Pike had a skill built from his own memos. By the article's account, drafting could begin with a product roadmap: he would upload it into a Claude project, call up the skill, and get back a first draft that read in his own voice. The article's guidance treats AI output as suited to drafting rather than final judgment, since AI can still hallucinate.

**Still a vision.** Pike looked ahead to a time when prompt libraries and skills would hand a team's accumulated knowledge to its newest lawyers. Reading old memos to absorb the house style would give way to invoking a skill. He imagined such a skill teaching Claude to write like the team's product lawyer, or to format board minutes according to the corporate group's preferences. The article presents this as a future that Pike envisions, not as a practice already in place.

**His position on lawyers' jobs.** "We're not replacing lawyers," Pike said. "We're pushing out the frontier of what's possible. We're empowering them with the skills and tools they need to get their best work done."